**New here. After my code summarizes older messages, I still resend the last five turns exactly. What do I have to remove from them for Claude Fable 5.2?**

Remove the `thinking` and `redacted_thinking` blocks from those retained turns, and keep their text and tool calls. Claude Fable 5.2 has preserved thinking, so the Claude API checks each thinking block against the messages that came before it, and your summary has replaced those messages.

```python
kept = [b for b in turn["content"]
        if b["type"] not in ("thinking", "redacted_thinking")]
```

This costs you the reasoning in those turns, and a rolling keep-last-N scheme pays that cost at every compaction. Don't compact while a `tool_use` awaits its `tool_result`; that turn must go back with its thinking intact.